# How to Prepare Claude Code on Amazon Bedrock for the 5.6 Models

Claude Code 2.1.354 introduced Claude Opus 5.6 (`claude-opus-5-6`, $4/$20 per Mtok, or million tokens) and Claude Sonnet 5.6 (`claude-sonnet-5-6`, $2/$10 per Mtok), each with a 1M context, as the default Opus and Sonnet on most plans and providers. These steps cover what that release changed on Amazon Bedrock.

1. **Check the endpoint.** On Bedrock's Mantle endpoint (`bedrock-mantle`), the two models weren't available yet as of 2.1.354.

2. **Check quota.** Opus and Sonnet changed to 5.6 in most Bedrock regions. With no quota, requests fail or hang; set `ANTHROPIC_DEFAULT_OPUS_MODEL` and `ANTHROPIC_DEFAULT_SONNET_MODEL` in that case.

3. **Check the region.** The EU, Japan and Australia stay on an older Opus and Sonnet while they have no 5.6 profile. This variable moves all models to global profiles:

   ```bash
   export ANTHROPIC_BEDROCK_REGION_PREFIX=global
   ```

4. **Review full model IDs.** An ID such as `claude-opus-5-6` can go to the `global.` profile when your region has none. To stay in your region, map the ID to a regional profile in `modelOverrides`.

5. **Decide about the to-do list.** In most Bedrock regions, `sonnet` and `opusplan` moved from 4.5 to Sonnet 5.6, and on Claude Platform on AWS they moved from 4.6. That move turns the to-do list off. To keep it:

   ```bash
   export CLAUDE_CODE_ENABLE_TODO_TOOLS=1
   ```

6. **Decide about auto mode.** Terminal and VS Code sessions moved to Sonnet 5.6 on Bedrock start in auto mode if no mode is set. Setting `disableAutoMode` to `"disable"` stops this.